Retries with backoff were the first idea at a veterinary-supplies wholesaler on Claude Enterprise. Its internal tool reads organization events without trouble, yet every request for uploaded files comes back with status 403, and the developer suspected a temporary fault.

Retrying changes nothing here. The tool calls the Compliance API with a Console Admin API key, and a 403 from a chat, file, or other content or directory endpoint means that the key is missing a required scope. The error names the scope that the endpoint family needs, which for files is `read:compliance_user_data`.

Only a Compliance Access Key created in claude.ai can carry such scopes, so another Console Admin API key would fail the same way. The primary owner or an organization owner creates the Compliance Access Key with `read:compliance_user_data`. A standalone Claude Console organization, one with no parent organization, cannot create this key type.